A technical writer is drafting an internal runbook for standing up a coding agent in a new AWS account. His first draft has a single deploy command, and a reviewer tells him one run is not enough.

The reviewer is following the new-fork checklist in LEARNINGS.md, part of Anthropic's archived riv2025-long-horizon-coding-agent-demo. It deploys the infrastructure in two passes with a manual step between them. The first pass leaves the role name empty:

```bash
make deploy-infra AGENTCORE_ROLE_NAME=""
```

The deployer then creates the AgentCore execution role manually, with a Bedrock trust policy. AgentCore is the AWS Bedrock service the demo uses together with the Claude Agent SDK. Once the role exists, the second pass runs without the override:

```bash
make deploy-infra
```

His runbook should list the three steps in that order, followed by the permission policies the checklist adds to the role afterward.